An admin on a Team or Enterprise plan may want the Claude in Chrome browser extension to be usable with the company's Claude organization and not with some other one. Restricting the extension to a given organization is done on the Chrome side, by deploying an enterprise policy. The policy that sets this limit is named `forceLoginOrgUUID`.